The Finance & Accounting plugin is one of the plugins that Anthropic hosts in its GitHub repository anthropics/knowledge-work-plugins. It is primarily designed for Cowork, Anthropic's agentic desktop application, though it also works in Claude Code. Its README lists six kinds of work that it supports: month-end close, journal entry preparation, account reconciliation, financial statement generation, variance analysis and SOX (Sarbanes-Oxley) audit support.